**When a default Claude Code settings write comes back with 400**

An HTTP 400 on a write of default Claude Code managed settings can carry one of five listed codes in `error.details.error_code`: `settings_history_limit_exceeded`, `settings_document_limit_exceeded`, `request_body_timeout`, `cmek_key_disabled` or `cmek_feature_unsupported`. These codes are listed for the Claude API endpoint `POST /v1/organizations/claude_code/managed_settings/rbac_group_default`, a beta open only to Claude Enterprise organizations. General Claude API HTTP errors remain possible in addition to these five.